On the Claude API, the `x-api-key` header has a single use: it carries API keys. An access token from the `ant` CLI, such as the output of `ant auth print-credentials --access-token`, is a different kind of credential and does not go in `x-api-key`. That token is sent in the `Authorization` header as a bearer token.